**Q: How can I see from the AWS side that Claude is using my key?**

Look at your cloud provider's audit log. After you attach a customer-managed encryption key (CMEK) to a workspace on Claude Platform and the key takes effect, Anthropic's calls to the key show up in that log. The Claude Console's **Workspace settings updated.** message appears when you confirm the attachment, while the log entries depend on the key having taken effect. With AWS KMS, you may also spot access-denied errors in CloudTrail. Each check of the key in Claude produces four of them. They are expected, and you can filter them out.